`speed`, `effort` and `inference_geo` are optional keys of the object form of `model` on a CreateAgent request in Claude Managed Agents (beta). The full shape is `{id, speed?, effort?, inference_geo?}`, where `id` names the model and the question marks flag optional keys. `model` itself is required, and both of these values are accepted:

```json
"model": "claude-opus-5-6"
```

```json
"model": { "id": "claude-opus-5-6" }
```

Only the object form has room for the speed, effort and inference geography settings.